The cold-start-interview skill of the commercial-legal plugin, in Anthropic's claude-for-legal repository, makes an offer at the end of Part 2, its playbook portion, if the user didn't upload a playbook. Claude proposes writing the captured positions up as a standalone playbook document. The content is the same as what went into the practice profile, but it is formatted as a team-facing document that can be shared, maintained, circulated or handed to a new hire.